Traffic from a user's device to a connector's address is expected when the standalone Claude Code command-line tool runs on Claude for Government. For a connector that uses OAuth, traffic to the connector's sign-in service is expected as well. A reviewer listing the domains that Claude Code needs can identify these connectors by checking which ones an administrator applied to **Claude Code** on the **Connectors** card.